Suppose a tool call in an eval transcript carries a 40 KB payload. The hillclimb report built by Claude Platform's eval tooling will not hold all of it, because the data embedded in `report.html` shortens tool payloads once they exceed 24 KB. Alongside the shortened content, the reader gets a pointer to the trace file. This behavior is the embed's clipping of tool payloads.